**Q: It looks to me like memory stores in the Claude Platform's beta Bedrock API can be both deleted and archived, through different calls. Have I got that right?**

You have. The beta Bedrock API lists six operations on memory stores, and deleting and archiving are separate ones. Deleting is a `DELETE` on the store's path, and archiving is a `POST` to its `archive` sub-path.

```
POST   /anthropic/v1/memory_stores                             create
GET    /anthropic/v1/memory_stores                             list
GET    /anthropic/v1/memory_stores/{memory_store_id}           retrieve
POST   /anthropic/v1/memory_stores/{memory_store_id}           update
DELETE /anthropic/v1/memory_stores/{memory_store_id}           delete
POST   /anthropic/v1/memory_stores/{memory_store_id}/archive   archive
```

Creating and listing act on the collection path, while retrieving, updating and deleting share the path that ends in `{memory_store_id}`.